A user who asks for an Excel workbook or a PDF in a task and receives a CSV, HTML or Markdown file may be on a device that can't run Claude's virtual machine. Word and PowerPoint files are unavailable there too, and so are shell commands. These are the limits of tasks without the virtual machine, which Claude Desktop on third-party (3P) supports from Claude Desktop 20.3155.0 onward.